Priya runs platform operations at a logistics company. On Monday an environment behaved differently than it had on Friday, and she has been asking colleagues in chat whether anyone touched it.

The Claude Compliance API keeps that history. `GET /v1/compliance/activities` lists activities for the authenticated tenant, and the type `environment_updated` (the `EnvironmentUpdated` object) records that an environment was updated:

```
GET /v1/compliance/activities?activity_types[]=environment_updated
```

Each matching activity has an `actor`, an `environment_id` holding the tagged ID of the updated environment, and an `updates` array listing the field-level changes applied in that update. The fields `id`, `created_at`, `organization_id` and `organization_uuid` are optional. Priya picks out the records with her environment's ID and reads the actor and the changes. A page may be shorter than `limit` while `has_more` is `true`, so she keeps paging until `has_more` is `false`.